For a trial run, a developer at a craft-brewery distributor set up a test mail server and signed its certificate with an authority she created herself. Her self-hosted Claude Managed Agents server, which should send risk detection emails about flagged agent sessions, logs this instead:

```
the certificate is signed by an authority this host does not trust
```

The Managed Agents server doesn't recognize whoever issued the mail server's certificate. She has two ways forward. One is to give the mail server a certificate from an authority that the Managed Agents server already trusts. The other is to keep her own certificate authority and set the Managed Agents server up to trust it. Either fix is followed by a server restart. The same message shows up when she runs the `check-mail` command.